**Stream timers: two ways to survive Claude's thinking**

A client's or proxy's timer ends a streaming connection when its timeout passes, and a Claude API stream can hit that timeout while Claude is thinking. Either of two changes fixes it. One is to restart the timer each time any event arrives on the stream. The other is to set a longer timeout. The timer at fault may live in the client or in a proxy, so the change belongs wherever the connection is being cut.